Renée, a VP of engineering, chairs calibration, the meeting where managers compare their reviews. Each of her six managers shows up with a different format, different kinds of evidence and a slightly different reading of the levels, so the group struggles to compare one engineer with another.

One of those managers has already customized the `/performance-review` skill, which comes from the Human Resources plugin for Claude Cowork. The customized version carries that manager's career framework, evidence sources and tone. The skill can be shared with teammates, so Renée asks the manager to share it with the other five. Every manager in the org then drafts against the same ladder, and calibration compares like with like.